**A quarterly usage briefing and a product rollout**

Before a leadership meeting, Gabriel needs to show how Claude use in his department has changed over recent months and who relies on it most. He also expects to be asked to change which products the department's staff get. His first idea was to survey everyone by email.

As an organization owner in Claude for Government, he can do both jobs in the organization admin portal. The **Analytics** page lets him review requests, tokens and top users over time across the organization, which supplies the trend and the heaviest users for his briefing.

The **Config** page is where he adjusts product settings, such as which products members get. Those settings are for everyone in the organization, so a change that Gabriel makes there covers the whole department.